`graph_cloud` is a Claude Office add-in manifest key that takes a single enum value, never a URL. Each value maps to a fixed pair of Microsoft Graph and Entra endpoints. `global` covers Commercial or GCC tenants, is the default and may be omitted. `us-gov-high` (GCC High) and `china` (21Vianet) are auto-detected and are set explicitly only to pin them. `us-gov-dod` (US Gov DoD) is always required, because DoD shares an authority host with GCC High and auto-detect picks GCC High.